**I'd like an agent to go through our backlog every morning without anyone pressing a button. We're on Claude Managed Agents via Amazon Bedrock. Which AWS service should I reach for?**

Use Amazon EventBridge Scheduler, which can start Claude Managed Agents sessions on a schedule.

It is one of the AWS services that Claude Managed Agents works with on Amazon Bedrock, where the product is in beta and AWS operates and bills it. The other two handle tools instead of timing. Amazon Bedrock AgentCore Runtime runs the agent's built-in tools in your AWS account, with a separate container for each session, and Amazon Bedrock AgentCore Gateway supplies the agent's MCP tools. AWS's guide to Claude Managed Agents has the integration details.